**Q: Drafting a runbook for a 503 from `POST /v1/user_profiles/{id}/unlink`. What are the options and their catches?**

Start from the fact that this Claude API endpoint might have ended only some of the customer's Linked billing connections. You have two recoveries:

- **Revoke by ID:** send a revocation request to `auth.claude.com` for each `connection_id` you stored before the failed call. It works at any time, ends what's left, and leaves alone any connection the customer made since.
- **Repeat the unlink with backoff:** this works within a day of the first request, but it also ends a connection the customer made in the meantime.

Linked billing is part of Claude Platform OAuth, a beta whose behavior can change and that might not suit production use.